# Operators and their targets in Claude Code's vim editor mode

Claude Code can edit the prompt input with vim-style keys once you turn them on through `/config` → Editor mode. In NORMAL mode, keys act as commands. Many commands pair an operator (`d` for delete, `c` for change, `y` for yank, meaning copy) with a target that says how far the operator reaches.

**Deleting.** `x` removes one character, `dd` the line, and `D` everything to the end of the line. `dw`, `de` and `db` delete a word, to the end of a word, or backward. `dj` and `dk` take the current line together with the line below or above, while `dgg` and `dG` run from the current line to the first or last line. On the current line, `df{char}` deletes through the next occurrence of a character, and `dt{char}` stops short of it.

**Changing.** `cc`, `C` and `cw`/`ce`/`cb` are the change counterparts of `dd`, `D` and `dw`/`de`/`db`. `r{char}` overwrites the character under the cursor. `s` deletes that character and enters INSERT mode, and `S` clears the line and enters INSERT mode.

**Line start and brackets.** `d0`, `c0` and `y0` work from the cursor back to the beginning of the line. `d%`, `c%` and `y%` work from the cursor through the bracket that the `%` motion jumps to, and they need Claude Code v2.1.301 or later.

**Text objects.** An operator can also take a text object, in an inner (`i`) or around (`a`) form:

| Object | Covers |
| :- | :- |
| `iw`/`aw` | word |
| `iW`/`aW` | whitespace-delimited WORD |
| `i"`/`a"` | double quotes |
| `i'`/`a'` | single quotes |
| `i(`/`a(` | parentheses |
| `i[`/`a[` | brackets |
| `i{`/`a{` | braces |

For example, `di(` deletes inside parentheses and `ya{` yanks around braces.